# Worked example: reading two browser tool use blocks

A tool use block in the Claude platform's beta Messages API represents a tool call. The two examples here come from the browser toolset, with made-up `id` values and a placeholder tab identifier.

```json
{
  "type": "tool_use",
  "id": "example_1",
  "name": "double_click",
  "toolset_name": "browser",
  "input": {
    "target": { "type": "ref", "ref": "ref_7" },
    "modifiers": "ctrl+shift"
  }
}
```

This first block is a `BetaBrowserDoubleClickToolUseBlock`. Its `input` is a `BetaBrowserDoubleClickInput`, which asks for a double left-click. The `target` here is an element reference, though a viewport coordinate is also allowed. The optional `modifiers` chord "ctrl+shift" is held for the duration of the action; "shift" and "cmd+alt" are other examples. Because `tab_id` is omitted, the click goes to the active tab.

```json
{
  "type": "tool_use",
  "id": "example_2",
  "name": "close_tab",
  "toolset_name": "browser",
  "input": { "tab_id": "<tab to close>" }
}
```

The second block is a `BetaBrowserCloseTabToolUseBlock`. Its `input`, a `BetaBrowserCloseTabInput`, consists of one string field, `tab_id`, which names the tab to close.

Both blocks share the same outer shape. The `type` is `"tool_use"`, the `toolset_name` is `"browser"`, and the `id` must match the pattern `^[a-zA-Z0-9_-]+$`, which allows letters, digits, underscores and hyphens. What separates them is the `name` and the kind of `input`.

Neither example includes `caller`, which is optional. When present, it is a `BetaToolUseCaller` that indicates which party invoked the tool call: the model directly, or a server tool on its behalf.